# True or false: five claims about Managed Agents outcomes

Outcomes let a Claude Managed Agents session work toward a stated result, revising its output until a grader finds that a rubric is met. Test each claim before reading the answer.

**1. Choosing a newer model takes outcomes out of beta.**
False. Whichever model runs the session, `claude-haiku-4-5-20251001` or `claude-opus-5-6` alike, the outcomes feature is in beta.

**2. Outcomes have the same status on Claude Platform on AWS as on the Claude API.**
True. Claude Platform on AWS offers them in beta, and so does Claude Models on Google Cloud (Anthropic managed). Neither platform is ahead of or behind the Claude API in status.

**3. No Managed Agents setup can have zero data retention (ZDR).**
False, by one exception. Self-hosted Managed Agents under Legacy ZDR is the sole eligible case. Every other session that runs an outcome is ineligible for ZDR.

**4. Outcomes are assessed for HIPAA separately from the rest of Managed Agents.**
False. Managed Agents is not eligible for HIPAA, and that ruling extends to all of its sub-features, outcomes among them. The Legacy ZDR exception in claim 3 concerns data retention and does not carry over to HIPAA.

**5. Per-user credentials are registered when the session is created.**
True. Vaults are the Managed Agents feature for this kind of authentication. When an agent must act with a particular user's credentials, the developer registers them through vaults at session creation, which comes before any `user.define_outcome` event is sent to that session.